**`docs` and `search`: sample routes to replace**

`docs` and `search` are example routes in the reference Docker Compose configs for a Claude Enterprise MCP tunnel. Swap in your own, keeping at least one. Each route appears in the proxy config, `config/mcp-proxy.yaml`:

```yaml
routes:
  docs: http://docs-mcp.example.corp:8080
  search: http://10.0.12.7:9000
```

It appears again, by name only, in the tunnel client config, `config/tunnel-client.yaml`:

```yaml
servers:
  - name: docs
  - name: search
```

If this deployment is another install of an existing tunnel, use the routes that the tunnel already has.